Saying "check if my CLAUDE.md is up to date" is one way to begin an audit of a repository's CLAUDE.md files, and saying "audit my CLAUDE.md files" is another. With the CLAUDE.md Management plugin from the Claude marketplace, either phrase triggers the plugin's audit skill, whose name is claude-md-improver.